**Q: I assume the privacy-legal plugin has a hidden state file somewhere that tracks which matter I'm working on. Where is it?**

There is no separate state file. In the privacy-legal plugin from Anthropic's claude-for-legal repository, the single source of truth is the `Active matter:` line under `## Matter workspaces` in the practice-level CLAUDE.md, located at `~/.claude/plugins/config/claude-for-legal/privacy-legal/CLAUDE.md`. Running `/privacy-legal:matter-workspace switch <slug>` edits that line to name the chosen matter by its slug, or short identifier. Running `/privacy-legal:matter-workspace none` detaches from every matter by setting the line's value to:

```
none — practice-level context only
```

Reading that one line therefore shows which matter is currently active.